Among the constant behaviors of the `code-migration` skill in the Claude Code Migration Kit are two about reporting and recommending. Claude is told to report progress as burndown numbers rather than prose, taken from the queue runner's status command:

```
queue_runner.mjs status
```

The skill also states that "Don't migrate" and "stop here" are valid recommendations at every gate, the sign-off points where workflows end.